Hana works in security operations. Her data center has servers fitted with BlueField devices, and she has been asked to stand up something that runs on the BlueField side and watches for suspicious behavior on both the device and the server it is attached to.

The service that fits is the DOCA Argus Service. The NVIDIA DOCA plugin's listing in the Claude marketplace describes it as the packaged BlueField-side runtime-security container that watches the BlueField and the attached host for suspicious activity. The plugin includes a skill named doca-argus, meant for use when someone is deploying or operating that service. Both verbs apply to Hana: she first has to deploy the container, and afterward she has to keep it running. She can reach the skill by adding the NVIDIA DOCA plugin from its marketplace page with "Add to Claude."